**Paying only for the browser actions an agent needs**

An agent that never uses certain browser actions doesn't have to carry their definitions in every Claude request, because switching those member tools off lowers the input token count. The opposite change costs more: roughly 880 extra tokens when all four optional members are turned on. To see the effect, get an estimate from the token counting endpoint before sending, then read the exact figure from `usage` in the response. Members of the browser use tool are disabled through `configs` on the `browser_toolset_20260801` entry.